**Q: Swapping only the URL should be enough to move my managed identity request from a VM to App Service, correct? It fetches the Entra token we exchange for Claude API access.**

The header and API version change too.

| | VMs, VM Scale Sets | App Service, Functions, Container Apps |
| --- | --- | --- |
| URL | `http://169.254.169.254/metadata/identity/oauth2/token` | Value of `IDENTITY_ENDPOINT` |
| Header | `Metadata: true` | `X-IDENTITY-HEADER`, set from `IDENTITY_HEADER` |
| `api-version` | `2018-02-01` | `2019-08-01` |

The VM URL is the Azure Instance Metadata Service (IMDS), which App Service cannot reach. `IDENTITY_ENDPOINT` and `IDENTITY_HEADER` are environment variables. If the resource has multiple user-assigned identities, add the request parameter `client_id=<IDENTITY_CLIENT_ID>` to select one.